**Q: Every user of my MCP server sees exactly the same tools. How do I tell a gateway it can keep one copy for everybody?**

Set `cacheScope: "public"` on the result. The `cacheScope` field comes from the Model Context Protocol proposal SEP-2549 (created 2026-04-09, status Final) and controls who may cache a response. The value `"public"` states that the response contains no user-specific data, so any client, shared gateway, or caching proxy MAY store it and serve it to any user.

It suits lists of tools, prompts, and resource templates that are identical for all users, which matches your `tools/list` result. A filtered list that varies per user should be `"private"` instead. For requirements changed since finalization, refer to the current MCP specification.